An analyst, Odile, asks Claude Code to pass a spreadsheet export to one of the services she connected through claude.ai. Nothing arrives, and she wonders whether the file was the wrong type.

What she connected is a claude.ai connector, and the text Claude Code displays tells her the reason. An organization policy can block Claude Code from sending files to claude.ai connectors. When it does, Claude Code shows one of these two messages:

```
No file was sent: an organization policy doesn't allow sending files to claude.ai connectors
```

```
Your organization's settings don't allow sending files to connectors
```

Either wording points to her organization's policy as the cause, so the spreadsheet's format isn't what stopped it. A different message, `No file was sent: the first time that Claude Code sends a file to a connector`, concerns approving the file instead.